**Q: How do I show label-and-value details, like status and priority, in a Zoom Team Chat bot message, with a line under them?**

Combine two layout components from the Zoom plugin's message card reference. The `fields` component displays key-value pairs in columns, taken from an `items` array of objects with a `key` and a `value`. The `divider` component draws a horizontal line separator and needs nothing beyond its type.

```javascript
"body": [
  {
    "type": "fields",
    "items": [
      { "key": "Status", "value": "Active" },
      { "key": "Priority", "value": "High" },
      { "key": "Assignee", "value": "John Doe" }
    ]
  },
  { "type": "divider" }
]
```

The reference caps each field key and each value at 256 characters, and it recommends concise keys such as "Status".